Not every question about Claude activity calls for one of Anthropic's two product analytics APIs. Someone who only wants to look at engagement and adoption data, without writing code, can open https://claude.ai/analytics/activity, the Analytics dashboard in claude.ai. Governance and auditing needs are different again: conversation content, raw activity events, and the actions of individual users belong to the Compliance API.